**Why and when the single-agent-loop-kit merges two subagents**

Anthropic's single-agent-loop-kit is a reference implementation, not maintained and not accepting contributions, for moving a multi-agent system toward one agent loop. The systems it starts from have a router or orchestrator in front of specialist subagents. Step 2 of the kit's skill, "Merge two subagents" (`skill/steps/02-merge.md`), handles any row whose verdict is `merge:<other>`.

A pair of subagents fits that verdict in one of three situations: they chain on each other's output, they read the same data, or they run together in most traces. The step works through such pairs one at a time.

The kit's argument for merging concerns the handoff, the point where work passes from one agent to the next. Merging removes a handoff, and with it the summary that gets lost in the handoff.

The router has to reflect the new arrangement. Its two entries become one, and its rules about calling one agent before the other are deleted. The old pair is hidden at this stage but not destroyed: its code and prompts remain in the repo, out of the router's sight, until the person running the migration says keep. The variant that gets scored on the eval offers only the merged agent.

One shortcut exists. Folding, which is step 3 of the skill, turns a subagent into a skill and tools in the main agent. When both subagents are thin and the merged agent would obviously be folded next, the pair can be folded straight into the main agent with step 3, skipping the merge. The kit still counts that as one change with one eval run.